**Worked example: closing all Claude Code marketplaces, then reopening a few**

An administrator wants to start from no plugin marketplaces, the catalogs from which Claude Code installs plugins, and then approve sources one at a time in managed settings.

The first policy empties the allowlist:

```json
{
  "strictKnownMarketplaces": [],
  "syncClaudeAiPlugins": false
}
```

An empty `strictKnownMarketplaces` shuts out every source, the official marketplace included. Plugins synced from claude.ai come from each user's account, so the empty list doesn't reach them. The second key (v2.1.273 or later) stops them in terminal sessions while the organization's **Plugins and skills** setting on claude.ai stays on. Turning that setting off is the other way to stop them.

Later the administrator approves a GitLab repository, a hosted catalog, and whatever is placed under `/opt/approved/`:

```json
{
  "strictKnownMarketplaces": [
    { "source": "git", "url": "https://gitlab.example.com/tools/plugins.git" },
    { "source": "url", "url": "https://plugins.example.com/marketplace.json" },
    { "source": "pathPattern", "pathPattern": "^/opt/approved/" }
  ],
  "syncClaudeAiPlugins": false
}
```

The first two entries match exactly. A `git` entry may add `ref` and `path`, as may a `github` entry such as `{ "source": "github", "repo": "your-org/approved-plugins" }`.

The third entry is a regular expression applied to the `path` of `file` and `directory` sources. Its leading `^` pins the directory prefix; without it the pattern could match anywhere in a path. For one fixed location, an exact entry with an absolute path works too: `{ "source": "file", "path": "/opt/marketplace/marketplace.json" }` or `{ "source": "directory", "path": "/opt/marketplace/plugins" }`. Besides `pathPattern`, the forms that admit sources without an exact match are `hostPattern`, also a regular expression, and the `github` owner wildcard, which matches by owner.